Package installs and page fetches by Claude's tools in Claude for Government depend on a list of permitted hostnames that starts as **None listed**. In Claude Desktop, it governs web fetch and shell commands in Chat and Cowork, inline visualizations (charts, diagrams, and forms drawn in replies), and sandboxed shell commands in Code sessions on macOS and Linux. For the Claude Code command-line tool, it governs sandboxed shell commands while **Shell command sandbox** is **On**. Connectors, web search, and the app's own connections fall outside it. Administrators edit this list as **Allowed network hosts**.